The math teacher plan outlined in the `k12-lesson-differentiation` skill, from the repository anthropics/k12-teacher-skills, begins with a title and header lines:

```markdown
# Differentiation Plan: [Lesson Title]

**Standard:** [verbatim]  **Grade:** [X]  **Duration:** [X min]  **Curriculum:** [IM / General]
```

IM stands for Illustrative Mathematics, and a learner-needs line follows. The sections then run in this order: Learning Objective, Differentiation Overview, Tier Design, Formative Check, Anchor Activity, Flexible Grouping, Why this works (1), Why this works (2), and Next Steps.